Suppose you refreshed your AWS credentials, for instance with `aws sso login --profile myprofile`, the sign-in completed, and Claude Code still reports `AWS credentials expired or invalid`. The next step is to find out whether the identity works at all once Claude Code is out of the picture. Staying in the same shell and profile, run `aws sts get-caller-identity`. This step doesn't apply when the hint says credentials are managed by this environment, because the launching app owns the credential then.